Neither `openai-version` nor `openai-processing-ms` is returned by the OpenAI SDK compatibility layer, the feature that lets an official OpenAI SDK send requests to the Claude API. The omission affects programs that read response headers directly. Such programs can still rely on other headers that the layer fully supports, including `x-request-id` and `retry-after`.